A designer sizing the status strip of an editor plug-in asks the developer what kind of sentence will appear there while the coding agent works through files.

The strip will show progress updates, the short notes that Claude writes between tool calls, available on models including Claude Fable 5.2 and Claude Opus 5.6. Here is a sample run. A user asks why logins fail after an hour. Claude calls `read_file` on `auth.py`, and the result says that tokens last 3,600 seconds. Claude then writes its update: tokens in auth.py last an hour, and it is checking whether session.py refreshes them. The call to `read_file` on `session.py` comes next.

The note has two parts, a finding and a next step. To receive that text on the Messages API, set `thinking.display` to `"updates"` and send the `thinking-display-updates-2026-08-18` beta with each request, since the setting is in beta.